**Q: I'm new to administering Claude Code on Google Cloud. Before adding anything else, which built-in Google Cloud billing features can I use to watch and limit Claude spend?**

Four native billing capabilities apply. Per-project billing lets you host a dedicated project for Claude Code, which is a clean way to track its costs. Billing budgets and alerts notify you as actual spend crosses thresholds that you define. Spend caps enforce a service-level Google Cloud spend budget and can be lifted manually; Anthropic's October 27, 2026 article on Claude Code costs listed them as in Preview. BigQuery exports let you analyze Claude spend alongside the rest of your cloud costs.